A natural language interface for compliance data is the offering of one Cybersecurity entry in the Powered by Claude directory on claude.com, which collects businesses that use Claude. The interface comes from an integration with Claude that runs through the Model Context Protocol. Vanta is the company whose listing describes this integration.